**Q: I've been building text chats with Claude on Amazon Bedrock for a while. Where does an image go? Is it something separate from the conversation?**

It goes inside the conversation. With Claude on Amazon Bedrock, an image is another type of message part, and you place it in the user message just as you place a text part. The rule is one image part for each image you want to send, so three pictures need three image parts.

In Python, a user message with one picture and a question has two parts:

```python
[
    {"image": {"format": "png", "source": {"bytes": image_bytes}}},
    {"text": "What do you see in this image?"}
]
```

Here `image_bytes` holds the contents of the file, read in binary mode. A single request can carry up to 20 images across all of its messages.